A shipowner's commercial planner is deciding where to position vessels next quarter. She wants to look at port congestion, how the fleet is growing, how busy ships are, and recent charter deals, and she would like to do it through Claude.

The Kpler MCP connector offers read-only tools for each topic:

```
kpler_get_congestion_series
kpler_get_congestion_vessels
kpler_get_fleet_development_series
kpler_get_fleet_development_vessels
kpler_get_fleet_utilization_series
kpler_get_fleet_utilization_vessels
kpler_get_freight_fixtures
kpler_get_freight_metrics_series_alt
```

Congestion, fleet development and fleet utilization each come as a pair, one tool ending in `_series` and one in `_vessels`. The freight side has `kpler_get_freight_fixtures`, for fixtures (agreed charters), and `kpler_get_freight_metrics_series_alt`. She puts her questions in plain English, with no SQL required.